**The previews demo only lets me click one card, so AskUserQuestion must be single-choice only, right?**

That restriction comes from the demo, not the tool. `AskUserQuestion` in the Claude Agent SDK supports `multiSelect: true` on a per-question basis. The AskUserQuestion HTML previews demo (TypeScript and React) simply sends back one label per pick.

Supporting multi-select takes three changes to the demo:

1. Change `pick()`, the function that handles a selection, so it accumulates labels.
2. Add a "Done" button so the user can signal that the selection is complete.
3. Join the collected labels with `", "` in the answer value.